**I've always had my eval script multiply tokens by a price constant and save the cost per row. Should I do the same for a Claude eval?**

Leave cost out of the runner in the `/claude-api build-eval` layout. The `cost_usd` value is derived afterwards from each `results.jsonl` row's `model` × `usage`, plus `judge_model` × `judge_usage` when those fields exist. The full report viewer does this when it is on disk, and otherwise it is calculated at reporting time.

Because the rate follows the row's recorded model, swapping models can't carry an old price along. If a model grades your outputs, record `judge_model` and `judge_usage` too. Omitting them can hide up to half the real cost of a model-graded eval.